**The four content delete endpoints**

Delete chat, Delete file, Delete project document, and Delete project remove chats, files, project documents, and entire projects through the Claude Enterprise Compliance API. Delete file covers two cases, chat files and project files. Delete project document removes one project document, identified by ID. A successful call to any of the four is permanent, and no recovery window follows. A delete also doesn't always remove all related content, so some material can remain afterward.